**We're on Slack Enterprise Grid, and one workspace has its own Claude install plus the org-wide one. What order do I do things in so its Claude data really gets deleted?**

Deal with the org-wide installation first. Ask a Slack Org Owner or Org Admin to remove the workspace from the org-wide installation of Claude Tag, and only then uninstall the app from the workspace itself.

The order matters because, when the Grid is connected to Claude and an org-wide installation also includes the workspace, uninstalling the workspace's own copy leaves Claude working there, and the workspace's data might not be deleted. "Might not" is no guarantee of survival either. If you want to keep that workspace's Claude data, leave the workspace's own installation in place.